The example Client ID Metadata Document in the Model Context Protocol (MCP) specification, version 2026-07-28, describes a client named "Example MCP Client" whose identifier is the URL where the document is hosted. Of the properties shown, `client_id`, `client_name` and `redirect_uris` are the required minimum.

```json
{
  "client_id": "https://app.example.com/oauth/client-metadata.json",
  "client_name": "Example MCP Client",
  "client_uri": "https://app.example.com",
  "logo_uri": "https://app.example.com/logo.png",
  "redirect_uris": [
    "http://127.0.0.1:3000/callback",
    "http://localhost:3000/callback"
  ],
  "application_type": "native",
  "grant_types": ["authorization_code"],
  "response_types": ["code"],
  "token_endpoint_auth_method": "none"
}
```